File checks are a beta part of Inference hooks, a feature available only to Claude Enterprise organizations. Inference hooks send chosen content to an AI security server that the organization selects and hold it for an allow or deny verdict before Claude processes it. By default that content is prompts and tool calls. File checks extend the inspection to uploaded files, including their Microsoft Purview sensitivity labels (MIP labels). A failed file check counts toward the same circuit breaker, the mechanism that halts enforcement after sustained server failures, as a failed prompt or tool call check.